A definition that reads well on paper still has to be checked against what Claude actually does with it. Consider an assistant on the Claude API that has both `search_database` and `send_email`. Its developer can try a lookup alone, an email alone, a task that needs both tools and a case in which the lookup returns an error, verifying each time that the tools are used correctly. Running through varied scenarios like these is the recommended step of testing tool interactions.